**Before I add it, I like to know exactly what a plugin exposes. Which tools come with Civitatis for Claude, and how many are there?**

The Civitatis plugin in the Claude marketplace provides seven tools. In alphabetical order, they are `add-to-cart`, `check-availability`, `check-availability-batch`, `get-activity-detail`, `list-activities`, `search-activities` and `suggest-itinerary`. Two of the seven names concern availability, three concern activities (listing, searching and getting detail), one concerns the cart and one concerns itineraries. The plugin as a whole is for searching, planning and booking guided tours, day trips and activities worldwide, with the booking itself completed on civitatis.com through a secure checkout link.